After thirty rounds of discussion, a contractor's renovation-estimating assistant swaps the old messages for a recap of rooms, materials and prices. Every later request opens with that same recap, and the developer wants the cache to cover it.

The recap comes from on-demand compaction, a Claude API beta (header `compact-2026-09-04`, select models) that returns a signed `compaction` block to sit first in `messages`. The feature works with prompt caching: set `cache_control` on the `compaction` block, and a cache breakpoint is placed after the summary. Leave the block's `content` and `signature` as the API returned them, since changing either causes a 400 error.

With caching on, `input_tokens` counts only tokens after the last breakpoint. When estimating the next request's size, include `cache_read_input_tokens` and `cache_creation_input_tokens` alongside `input_tokens` and `output_tokens`.